**Q: There's a Claude 4 System Card, so presumably I read the "Claude 5 System Card" to learn about Opus 5 and Sonnet 5?**

The Claude Platform "Model cards" page lists nothing under that title. Claude Opus 5 and Claude Sonnet 5 are documented individually, each in its own system card (Anthropic's detailed documentation of a model). For Claude Opus 5, read the Claude Opus 5 System Card at https://www.anthropic.com/claude-opus-5-system-card. For Claude Sonnet 5, open the Claude Sonnet 5 System Card at https://www.anthropic.com/claude-sonnet-5-system-card. They are two different documents, so anyone studying both models needs both links. Neither address contains a `/document/` segment.